**`UserPromptExpansion` decision control (Claude Code)**

`UserPromptExpansion` hooks in Claude Code run when a user-typed command expands into a prompt, and they can block that expansion or add context. Setting `decision` to `"block"` prevents the command from expanding, and omitting the field lets it proceed. The `reason` text is shown to the user on a block. The `additionalContext` string is added to Claude's context alongside the expanded prompt. A hook may also block by exiting 2, in which case the block message shows its stderr text to the user, just as it would `reason`.